# Code review: Claude Code pins and allowlist for Google Cloud's Agent Platform

The change pins two models and adds an `availableModels` allowlist, the setting that filters which models users may select. Both models are meant to run with a 1M context window.

```bash
export ANTHROPIC_DEFAULT_OPUS_MODEL='claude-opus-4-6[1m]'
export ANTHROPIC_DEFAULT_SONNET_MODEL='claude-sonnet-4-6'
```

**Sonnet line: change requested.** Sonnet 4.6 has no native 1M window, so this pin gets 200K. On Agent Platform, as on Amazon Bedrock and Microsoft Foundry, the `[1m]` suffix belongs in each variable naming Opus 4.6 or Sonnet 4.6. Use `claude-sonnet-4-6[1m]`. A model with a native 1M window, such as Opus 4.8 or Sonnet 5, would get 1M with no suffix.

**Opus line: approved.** The provider never sees `[1m]`, since Claude Code strips it before sending the ID. Keep the suffix off any model that doesn't support 1M context.

**Allowlist entries.** An entry matches as an alias (`opus`), a version prefix (`claude-opus-4-8`), or a full provider-form ID. For pinned models, list the value from the `ANTHROPIC_DEFAULT_*_MODEL` variable. The suffix makes no difference here, because `[1m]` is removed from both the entry and the requested model before they are compared.

**Dated IDs.** When the ID Claude Code requests on Agent Platform carries an `@` date, the entry must include it. `claude-sonnet-4-5` does not match `claude-sonnet-4-5@20250929` under either `availableModelsMatch` setting. Sonnet 4.5 itself has retired on Agent Platform, so replace any entry that names it.

**Reuse on Bedrock.** Provider prefixes such as `us.anthropic.` stay on the ID during matching. To allow a specific model there, list its full provider-form ID or map it through `modelOverrides`.